Claude Code with Chrome, the integration built on the Claude in Chrome extension, can test a web application running on your machine. Give it a prompt such as:

```text
I just updated the login form validation. Can you open localhost:3000,
try submitting the form with invalid data, and check if the error
messages appear correctly?
```

Claude navigates to the local server, interacts with the form, and reports what it observes. This is a way to verify that your changes work while developing a web app.